Sending a customer's ID is the last step, not the first, when Claude traffic on Bedrock, Vertex AI or Foundry is attributed to end customers. The ID must already exist, which means the customer was registered in a Claude API organization (or, for Amazon Bedrock and Vertex AI, one on Claude Platform on AWS). After that, the cloud account must be linked to the same organization. Only then does the ID go out with requests. Two limits apply: Microsoft Foundry deployments must be hosted on Anthropic, and Bedrock takes the ID only on certain models and endpoints. The feature is called user profiles.